Medium-freedom instructions in an Agent Skill take the form of pseudocode or scripts with parameters. They suit tasks where a preferred pattern exists, some variation is acceptable, and configuration affects behavior. This example hands Claude a Python template to adapt:

````markdown
## Generate report

Use this template and customize as needed:

```python
def generate_report(data, format="markdown", include_charts=True):
    # Process data
    # Generate output in specified format
    # Optionally include visualizations
```
````

The template fixes the overall shape, while `format` and `include_charts` leave room for the output to differ.